**Which service does `send_message` belong to?**

A bare name like `send_message` doesn't say where the message goes, which matters once a Claude API application connects to several services or resources. Writing `slack_send_message` settles the question, and `github_list_prs` does the same for listing pull requests. With the service as a prefix, a supported model such as `claude-haiku-5-5` faces an unambiguous choice even as tools are added, and the benefit carries extra weight with tool search. The technique is called namespacing.